**Simplest plan: give every employee all our Agent Skills and let Claude pick. Any reason not to?**

Yes. Group Skills by organizational role instead, so each user's active set stays focused. A role-based bundle should hold only the Skills relevant to that role's daily workflows.

Selection accuracy is the reason. Each Agent Skill's metadata, meaning its name and description, competes for attention in the system prompt. With too many active, the right Skill might not be selected, or a relevant one might be missed entirely. A Claude API request also supports a maximum of 20 Skills. Use your evaluation suite to measure recall accuracy as a bundle grows, and stop adding Skills when performance degrades.